Trying each model in order is the client-side way to retry a refused Claude API request. The application keeps an ordered list of models, sends the request to the first, and checks in its own code whether the response has `stop_reason: "refusal"`, which marks a declined request. If it does, the identical request goes to the next model, and so on until one doesn't refuse. A two-model list could hold `claude-haiku-5-5` followed by `claude-sonnet-5-5`.